# Readiness Checklist Before Enforcing Inference Hooks Verdicts

Use this list when an AI security server moves from a prototype that allows everything to one that a Claude Enterprise organization relies on. The server is the HTTPS service that Anthropic calls through Inference hooks to get an allow or deny verdict.

**Unsigned traffic**
- The server rejects requests that arrive without a signature. Enabling Inference hooks requires a signing secret, and once one exists Anthropic signs everything it sends.
- No bypass exists for the connection test. The setup flow generates the secret before the first test, so that request is signed too.
- If the organization turned Inference hooks on before the secret was required, ask the administrator whether one has been generated. Requests remain unsigned until then. Accept them only until the administrator confirms the secret, and reject them afterward.

**Secret rotation**
- The configuration can hold a current and a previous secret, and a signature from either is accepted during a switchover.
- The overlap covers stragglers. The cutover is immediate, but the old secret can still appear on requests for about a minute, plus any already in flight.

**Clock and identifiers**
- `webhook-timestamp` values more than 5 minutes from the server's clock, earlier or later, are rejected.
- `webhook-id`, which equals the body's `request_id`, serves as the idempotency key.

**Verdict path**
- A policy denial returns HTTP 200 with `"action": "deny"`, never an error status.
- No code path emits an `action` other than `allow` or `deny`.
- The team knows the organization's failure handling setting. Any response other than HTTP 200 with a parseable verdict is a webhook failure, and that setting then determines whether the request is blocked or proceeds without inspection.